**Q: Can I open port 8000 on my claude-cookbooks research-agent container to the public so teammates can reach it?**

You should not. The research-agent server in `claude_agent_sdk/hosting/` has no authentication by default, and its README warns: "Do not expose port 8000 to the internet directly."

According to the README, the server must sit behind a gateway or proxy that does two jobs. First, it authenticates callers. Second, it only forwards session_ids that belong to the authenticated caller, where a `session_id` is the identifier in the route `POST /sessions/{session_id}/messages`. Where no gateway exists, as in the Modal tier with its public tunnel, the README says to set `AGENT_AUTH_TOKEN`, which it calls a minimal stand-in and not a replacement.